`client.beta.agents.create`, called with `name`, `model`, `mcp_servers` and `tools`, defines a Claude Managed Agents (beta) agent that uses an MCP (Model Context Protocol) server. This TypeScript version runs on `claude-opus-5-6`. Its `tools` array holds the `agent_toolset_20260401` entry, with both web tools off, and an `mcp_toolset` entry. Auth stays out of the definition and goes in a vault.

```typescript
const agent = await client.beta.agents.create({
  name: "MCP Agent",
  model: "claude-opus-5-6",
  mcp_servers: [
    { type: "url", name: "my-tools", url: "https://my-mcp-server.example.com/sse" },
  ],
  tools: [
    {
      type: "agent_toolset_20260401",
      default_config: { enabled: true, permission_policy: { type: "auto" } },
      configs: [
        { name: "web_fetch", enabled: false },
        { name: "web_search", enabled: false },
      ],
    },
    { type: "mcp_toolset", mcp_server_name: "my-tools" },
  ],
});
```